**Q: People here pin or rename old chats so retention won't delete them. Is that still safe in Claude Desktop?**

No. Claude Desktop v6.28899.2 (2026-11-19) narrowed what counts as activity for the session retention keys `chatSessionRetentionDays` and `coworkSessionRetentionDays`. These actions stopped counting:

- turning a connector or tool on or off
- renaming
- pinning
- moving to a project

Soon after updating, the app can permanently delete sessions that had been kept alive in those ways. The fix had to come before the update: administrators who wanted to keep such sessions were told to set all three retention periods to 3650 days, and to do it in the configuration that sets them.